An optional parameter in a Claude Agent SDK custom tool is an argument that Claude may leave out when it calls the tool. A custom tool is a function you define for Claude to call, and two of its parts handle optional parameters. The input schema, which declares the arguments the tool accepts, marks the parameter as optional. The handler, the async function that runs on each call, applies the default value when the argument is missing. TypeScript marks the field with Zod's `.optional()`, while Python uses the JSON Schema form and omits the parameter from `required`.